A startup founder has to decide whether to move his product to a newly released model. His team's test suite looks thorough, yet the results leave him unsure about switching, and he would like to hear someone at Anthropic discuss that doubt.

Anthropic's Hannah Moran took up this subject at Code with Claude in San Francisco, where she joined Michele Catasta, President & Head of AI at Replit, in his session on evaluating Replit Agent. Her part concerned evals, the tests teams use to measure a model's performance. She spoke on "what separates evals that look rigorous from ones that actually help teams adopt new models with confidence."

That distinction is the founder's question, since his tests appear rigorous and still don't settle the decision. The recording is available from the session's page on claude.com.